**Automatic model switches after a flagged message in Claude Code**

An automatic model switch can follow a flagged message in Claude Code. Version 2.1.287 changed what happens to effort during that switch: the session keeps your current effort level instead of taking on the default effort of the new model. Anthropic's changelog lists this among the behavior changes in that release.